**Decision Guide: Picking a Skill in the LaunchDarkly Plugin**

The LaunchDarkly plugin for Claude contains skills for distinct situations. Find the situation that matches yours.

**You are adding the LaunchDarkly SDK to a project.** The `apply` skill applies LaunchDarkly SDK onboarding. It installs the dependency, or a dual-SDK pair, and configures env and secrets with consent. It then adds init at the entrypoint or entrypoints and verifies that the code compiles. This skill is nested under `sdk-install`, and the step after it is `run`.

**You need a new config in LaunchDarkly.** Configs are what the plugin lets Claude create and update for your agents. Use `configs-create`, which helps you choose between agent and completion mode, create the config, add variations with models and prompts, and verify the setup.

**Your configs need to route to each other.** A multi-agent workflow of this kind calls for `agent-graphs`. The skill creates and manages agent graphs, which are directed graphs of configs connected by edges with handoff logic.

**You want flagging and releasing automated on GitHub.** Release Autopilot is the skill that turns on GitHub auto-flagging and auto-releasing. It is also the one to ask when a pull request wasn't classified and you want to know why.

**An observability alert is firing or recently fired.** Choose `alert-investigation`. After finding the firing and replaying the value that the alert evaluated, it decides whether you are looking at chronic noise or a new problem.